**Question:** I figured context editing on the Claude API launched as a summarizer that condenses old messages. My coworker says it only touched tool stuff. Who's right?

**Answer:** Your coworker is. Context editing launched in beta on September 29, 2025 to provide strategies for managing conversation context automatically, and its initial release supported clearing older tool results and tool calls when a conversation approached token limits. Summarization arrived later through separate features: client-side compaction was added to the Python and TypeScript SDKs on November 24, 2025, and the server-side compaction API launched in beta on February 5, 2026 on Claude Opus 4.6. Context editing itself was expanded with thinking block clearing on October 28, 2025.